Adopting Claude Opus 4.8 might shift the prose style of long-form writing, as can happen with any new model. If your product relies on a specific voice, re-evaluate its style prompts against the new baseline. For this model, the baseline tends toward direct, opinionated writing with minimal validation-forward phrasing and sparing emoji use.